Is a prompt cleanup worth an afternoon when nothing is broken? A developer at a car-wash membership service asks this after switching the account-help bot from Claude Sonnet 4.6 to Claude Sonnet 5. Answers are still correct, so the old prompt seems fine.

Correct answers can still be overpriced. In Anthropic's support-desk evaluation of the migration from Claude Sonnet 4.6 to Claude Sonnet 5, auditing the prompts cut the cost per ticket at the same accuracy. The measured benefit for this pair of models was money saved, not a higher score.

The audit is the `prompt-audit` command of the Claude API skill that ships with Claude Code:

```text
/claude-api prompt-audit
```

It reads the prompts and request code, reports what was written for a different model, and offers its edits as a diff to review.